**Managed settings and Claude Code mods**

Managed settings are the administrator's control over Claude Code mods, which are plugins that run code inside Claude Code. They can be deployed in three ways: as a file, through MDM, or from the claude.ai admin console. With them, an administrator decides whether mods run on users' machines at all, which mods run, and in what order. An organization can additionally install its own mod to watch or refuse what other mods do.